**Old limit was 8,000, I added 16,000 for thinking, so 24,000. Any catch on Claude Sonnet 5.6?**

One: at that size you have to stream. When `max_tokens` is greater than 21,333, the SDK requires you to stream the response, and 24,000 is past that line.

This comes up when migrating code that ran without thinking. Claude Sonnet 5.6 can't disable thinking, and coding, agent and document workloads need about 16,000 more tokens at `low` effort to make room for it. A starting value of 4,096 raised to 20,000 stays under the threshold, while your 8,000 doesn't. Work out the new limit for each Messages API call, and convert those above 21,333 to streaming.